Generating five million output tokens costs $250 at $50 per million and $200 at $40 per million. The higher rate, paired with $10 per million base input tokens, applies to Claude Fable 5, Claude Mythos 5, Claude Fable 5.1 and Claude Mythos 5.1. The lower rate, paired with $8 per million base input tokens, applies to Claude Fable 5.2 and Claude Mythos 5.2. Access differs from price, though: Claude Mythos 5, 5.1 and 5.2 are limited-availability models.